**Anthropic admits public benchmarks may have been in training data. Is that only a disclaimer, or did they test for it anywhere?**

They tested for it on one benchmark. "Optimizing for cost and intelligence" describes a recall check on SWE-bench Pro, where recall means a model reproducing parts of a task from training. SWE-bench Pro is Scale AI's benchmark, from the 2025 paper "SWE-Bench Pro: Can AI Agents Solve Long-Horizon Software Engineering Tasks?".

A model acting as judge found strong signs of recall on some problems, and Anthropic recounted several cost and score comparisons on the subset without them. The general warning still stands: the comparisons are a guide, and you should confirm them on your own tasks.